**Every time I commit, I type the same "run tests, run lint, then commit" instructions into Claude Code. Is there a way to save that, ideally so my teammates get it too?**

Turn it into a skill, which is Claude Code's way to reuse a workflow. Save a file called `SKILL.md` in `.claude/skills/<name>/`, and Claude Code creates a `/name` skill that the entire team can use. The folder name becomes the command.

For your case, a skill named `ship` would live here:

```
.claude/skills/ship/SKILL.md
```

You would then run `/ship` to run tests and lint before committing. Skills are plain Markdown, so colleagues can adopt one immediately. Posting the `SKILL.md` file in a team channel with a one-line description is an easy way to share it.